Sofia runs operations at a small agency on the Team plan with two Slack workspaces connected. A friend described turning Claude off channel by channel, but Sofia has clicked through every page and can't find any such toggle.

Nothing is missing from her account. On the Team plan, admins of Claude Tag (Claude working in a team's Slack channels) usually see one switch, Enable Claude Tag in Slack, on the Slack page, with no separate switches for workspaces or channels. Some exceptions exist, but this is the typical layout. On the earlier admin page, the same switch is labeled Enable Claude Tag on Default Slack.

She should know its reach before flipping it: the switch turns Claude Tag on or off in the channels of every connected workspace at once. Turning it off to quiet one workspace would silence the channels of the other as well.